Finding the governing rule is left to the clinic student, who gets directions instead of an answer. In a broken-heater eviction example, the directions are to begin with the state's landlord-tenant statute, move to case law on heater/heat specifically, and see `/research-start` for a roadmap. They appear in a `[RESEARCH NEEDED: ...]` block placed where the Rule of an Issue, Rule, Application, Conclusion memo would go. Handling the Rule as a research gap this way is specified by the `memo` skill of Anthropic's Claude for Law School Clinics (legal-clinic) plugin.